`text` blocks carry the progress updates written between tool calls on Claude Sonnet 5, Sonnet 4.6, Sonnet 4.5, Sonnet 4, Haiku 5.5 and Haiku 4.5. Claude Sonnet 5.6 handles them differently in the Messages API: an update longer than a sentence or two arrives in a `thinking` block, which has no text by default, so the interface stops showing it. Applications that showed the updates on Claude Sonnet 5.5 through the `between_tools` thinking type lose them too.